The label-copy generator at a craft brewery co-op reaches Claude through Microsoft Foundry. A new hire drafts a savings plan from a blog post about an app that called the Claude API directly, and attaches a projected saving to each feature the post praised.

Before those projections count, each feature needs a lookup: is it available on Microsoft Foundry now? Availability of Claude Platform features on Amazon Bedrock, Vertex AI and Microsoft Foundry changes across releases, so a cost profile reads the answer from current documentation and assumes neither yes nor no.

Measurement needs similar care. The Usage and Cost Analytics page does not list traffic from those three platforms, so its reports should not be presumed to cover it. The team asks whether that traffic appears in an organization whose reports it can access, and otherwise profiles from logged `usage` objects or the platform's billing view.